A foundation program officer reading about a chat tool for household workers is puzzled. How does the organization learn what people are struggling with while giving up some of the data? The tool is Ask Aya, which the National Domestic Workers Alliance (NDWA) built on Claude, and its privacy design had two parts. NDWA had a zero-data retention agreement with Anthropic, and it built systems to anonymize and aggregate conversations. Together these let NDWA track themes while respecting its users' privacy. Ai-jen Poo, NDWA's president and co-founder, saw the tradeoff as obvious. Worker organizations are "one of the last institutions that working people actually do trust," she said in Anthropic's case study, "and so it's worth not having that data, because it's worth more than anything."